**Tutorial: one classifier at two depths in Claude Approvals**

A team using Claude Approvals (public beta, Team and Enterprise plans) wants its risk classifier to look harder when a rule asks it to. An input, which is a value that a rule sets for a run, does this without a second classifier.

Declare the input under `inputs` with a `default` and either `values` or `min` and `max`. Then describe in the prompt what each value changes:

```yaml
# .claude/classifiers/change_risk/def.yml
version: 1
description: "How risky is this change to ship?"
model: opus
prompt: |
  Rate how risky this change is to ship.
  When rigor is quick, rate from the overall change.
  When rigor is thorough, consider every changed file.
inputs:
  rigor: { values: [quick, thorough], merge: right, default: quick }
outputs:
  risk: { type: ordinal, values: [low, medium, high] }
```

A rule in `.claude/approvals.yml` sets the value in parentheses after the classifier's name:

```yaml
override:
  - { if: "repo/change_risk(rigor=thorough) = low", verdict: { claude: comments, seats: 1 } }
```

Because `merge` is `right`, rules that ask for `quick` and `thorough` on the same pull request share one run with `thorough`, the later word in `values`.

If the rule gains more overrides, their order matters. With `run: sequential`, which is the default, the classifiers in an override normally wait for the overrides above it. Choosing `run: parallel` lets them all start at once, and that can bill runs that no verdict needed.

While tuning the prompt, expect reruns to stop giving new results: after three answers on the same diff, a `repo/` classifier normally repeats its last answer. Merging a change to the definition or prompt lets it run again, and so does pushing a commit that changes the diff.